**Q: How can I see whether customers leave a chat with our Claude support agent more annoyed than when they arrived?**

Measure sentiment maintenance. This business-impact metric assesses Claude's ability to maintain or improve customer sentiment over the course of a conversation. Use sentiment analysis tools to take two readings per conversation, one at the beginning and one at the end, and compare them.

The aim is maintained or improved sentiment in 90 percent of interactions. Both outcomes count: a customer whose sentiment stays level meets the goal, as does one whose sentiment rises. Only a decline counts against it. This differs from the customer satisfaction (CSAT) score, which usually comes from post-interaction surveys and has a target of 4 out of 5 or higher.